**Why a Claude Code session may pause or stop before its first request**

A pause of as long as 30 seconds before Claude Code sends its first request, or an error that halts the session, can come from server-managed settings that have not loaded yet. Version 2.1.359 (January 5, 2027) introduced both behaviors. The wait covered settings that supply a cloud provider, `ANTHROPIC_AUTH_TOKEN`, `ANTHROPIC_API_KEY` or `ANTHROPIC_BASE_URL`. The error applied when the settings supply an API key, a cloud provider or `ANTHROPIC_BASE_URL`, and it lasted until they loaded.